`ClaudeSDKClient` and `query()` from the Python Claude Agent SDK divide the work in the Claude Cookbook vulnerability detection pipeline (April 2026). `ClaudeSDKClient` hosts the threat model as a multi-turn session, a bootstrap turn followed by an interview turn, and that session writes `THREAT_MODEL.md`. `query()` handles the rest: find, triage and report are chained as separate `query()` calls that emit schema-conformant JSON. The pipeline uses `claude-opus-4-7`, and a real target requires authorization to assess its code.